Claude Code's own connections for inference, telemetry, and plugin updates run outside the sandbox in Claude Desktop Code sessions; the sandbox is the pair of network and filesystem limits applied to shell commands. Two optional features add to that list. With the iOS Simulator turned on, Claude's simulator tools operate outside the sandbox too. Where an administrator requires the sandbox but allows Code Mode, Claude's scripts also run outside it.